**Q: I spent a while finding an effort setting I liked on the older model. When I upgrade to Opus 4.7, what should I do with it? And can I change it partway through a job?**

Anthropic recommends that people upgrading to Claude Opus 4.7 experiment with effort levels rather than just port over an old setting. That advice comes from its April 16, 2026 article on using Opus 4.7 with Claude Code, which covers the levels `low`, `medium`, `high`, `xhigh` and `max`. You are not locked into one choice per job, either. In Claude Code, you can toggle between effort levels during the same task, which Anthropic describes as a way to manage token usage and reasoning more effectively.